In a text adventure game built on Claude Haiku 5.5, early turns use reasoning to plan the plot. Later turns switch it off, and at that point the game trims old scene descriptions from the history. The developer assumes that with reasoning off, those edits no longer matter.

They still do. The prefix check, which confirms that the conversation before a replayed `thinking` block hasn't changed, covers blocks already in the history even under `thinking: {"type": "disabled"}`. An edited history sent to Claude Haiku 5.5 with thinking disabled and only the preserved-thinking beta header was observed to list `thinking_mismatch_allowed`, marking blocks that failed.

Having the API discard them through `"drop_block"` is no option here, since `block_binding` with disabled thinking is a 400. Two remedies remain: keep the history append-only, or remove the `thinking` blocks from the edited turn onward before sending.